An employee who tries to link a work Microsoft 365 account to Claude can't connect before their organization's Microsoft Entra Global Administrator has given consent. The consent is a one-time step, and it's needed whichever Claude plan the employee uses, from Free to Enterprise. The work or school account they sign in with must also belong to a Microsoft Entra tenant. Together these two conditions form the Entra tenant requirement of the Microsoft 365 connector.